An organization with exactly one member cannot have that member removed through the Claude API. A second member must be added before the removal can go through. Calling the Remove User endpoint on the sole member produces an HTTP 400 response, and the value of `error.details.error_code` in its body is `cannot_remove_last_member`.